Harvest season is a bad time for surprises, so a vineyard-management software team wants every run of its irrigation-planning agent tied to the exact revision they tested. Their Go code currently passes only the agent's ID as a string.

Claude Managed Agents (`client.Beta` in the Go SDK) supports pinning a session to one agent version. The ID and version go into `anthropic.BetaManagedAgentsAgentParams`, passed as the `OfBetaManagedAgentsAgent` variant of `anthropic.BetaSessionNewParamsAgentUnion`:

```go
session, err := client.Beta.Sessions.New(ctx, anthropic.BetaSessionNewParams{
    Agent: anthropic.BetaSessionNewParamsAgentUnion{
        OfBetaManagedAgentsAgent: &anthropic.BetaManagedAgentsAgentParams{
            ID:      agent.ID,
            Version: anthropic.Int(agent.Version),
        },
    },
    EnvironmentID: environment.ID,
})
```

Here `agent` and `environment` are the previously created objects. This typed variant takes the place of `OfString`, which carries the ID alone. The team should check its dependency version, because Go SDK 2.16.0 and earlier name the field `OfBetaManagedAgentsAgents`, with a final `s`.